**Glossary: terms for reading Compliance API local sessions**

These entries apply to the local session endpoints under `/v1/compliance/apps/sessions/local`, which are available only to Claude Enterprise organizations, with coverage of some products in beta.

**Local session.** A conversation with Claude that runs on a user's machine, recorded as the Claude API calls the client makes. It has no server-side lifecycle, so the object carries an `updated_at` but no `status`; retention decides whether it is visible.

**Captured call.** One recorded Claude API call. A session needs at least one to be listed. Sessions that ended before capture started for the organization are therefore absent, and a session already under way at that moment shows its first captured call's time in `created_at`.

**Unavailable message.** A message in a listed session whose content is not returned, for example because Anthropic's data-handling policies withhold it. Appearing in the list is no promise of a complete transcript.

**Client-side deletion.** Removing a conversation in Claude for Microsoft 365 or in a Claude add-in for Google Docs, Google Sheets, or Google Slides. The API does not reflect it: local sessions have no `deleted_at` field, and the session remains listed until retention removes it.

**`user.id`.** The user identifier that is always set, including after the account is deleted.

**`user.email_address`.** `null` once the account is deleted, or once the user is no longer a member of any organization the key can read.

**`workspace_id`.** `null` for a session that was not associated with a workspace.

**Background session.** A separate list entry for Claude Science's own work, such as naming a conversation. Newer app versions include the reviewer and delegation tracks in that work; on older versions, some of it shows up as extra messages inside the conversation's own transcript. Both behaviors are expected.